An engineering director without a law degree expects a legal tool to hand him only a summary. He also plans to forward whatever he gets to an outside contract manufacturer.

Neither expectation fits the `/ip-legal:fto-triage` skill in Anthropic's claude-for-legal ip-legal plugin, which produces a first-pass memo on potentially blocking patents. When the user's Role is Non-lawyer, the skill tells Claude to deliver the full triage memo alongside the 1-page brief meant for an attorney. Its wording is "Do not withhold the analysis." The director therefore sees the whole memo, including the claim charts. Claude is also told to flag that the triage is a privileged research document that should not be forwarded to non-attorney third parties. A contract manufacturer falls into that group, so the memo should not go there.